Every test sign-in from Claude Desktop ends in `401`. Felipe decodes a token from his brand-new Microsoft Entra app registration and sees `iss` set to `https://sts.windows.net/TENANT/` and `aud` set to `api://CLIENT_ID`, neither of which his code expects.

Those are v1-format access tokens, which a new Entra registration emits by default. His bootstrap server, the endpoint returning each user's Claude Desktop configuration, checks for v2 values: `iss` `https://login.microsoftonline.com/TENANT/v2.0` and `aud` equal to the client ID. The fix is to set the accepted-token-version field in the registration's **Manifest** to `2`. Depending on the manifest view, the portal shows it as `accessTokenAcceptedVersion` or `api.requestedAccessTokenVersion`; he sets whichever appears. If he cannot change the field, his server must accept both the v1 and v2 forms.